**Typing the Agent tool's structured result**

Developers who handle the structured result of the Agent tool in the Claude Agent SDK for TypeScript have a published type to use for it. Release 0.3.207 published that type, and its shape is an exact match for the object that the tool emits. The name to use in TypeScript code is `AgentToolCompletedOutput`.